Rushing between calls, an advisor gets a message with two questions: what to do about an unmatched fund, and whether the holdings may be saved for risk analytics. He answers only the first. Under the portfolio-rebalance-review skill in Anthropic's Claude for Financial Advisors plugin, that reply is handled exactly like a no. The skill allows one save request per conversation, and asking again would be a second request. Without agreement, nothing is saved to the analytics platform and the analytics don't run. The review still goes forward with everything that needs no saved portfolio: the drift analysis, the model reads and mapping, the plan and the memo. The skill tells Claude not to offer Step 4b, which saves the proposed book, and not to offer the further analytics reads either.